**Resuming a dynamic workflow**

Resumability in Claude Code dynamic workflows is tied to the session. A dynamic workflow is an orchestration script that Claude writes and the runtime executes in the background, available from Claude Code v2.1.154. If a run is stopped, it can be resumed within the same session. A new session does not pick up the stopped run; it starts the workflow fresh. This differs from single-agent or subagent work, where an interruption restarts the turn.